**Capabilities of a ClaudeModel**

Capabilities, in the beta Swift package `ClaudeForFoundationModels` (OS 27 betas), are the declaration by each `ClaudeModel` of what it accepts: sampling parameters, effort levels, adaptive thinking, structured output and image input. The package acts as a bridge between Apple's Foundation Models framework and Claude, and it consults the capabilities to decide which request fields to send. The check matters because sending a field that a model rejects is a hard error. Compiled-in constants such as `.opus5_5` already carry the right capabilities.